A developer asking how to configure the DevExtreme CheckBox component (dxCheckBox), or how its value states work, is asking what one DevExpress skill for Claude was written to handle. The question can concern Angular, React, Vue, jQuery or ASP.NET Core Controls. That skill is devextreme-checkbox, and it comes with the Dx Devextreme plugin in the Claude marketplace.